**Q: I passed `limit=20` when listing plugins with the Python SDK and my loop printed far more than 20. Is the Claude Enterprise Plugins API ignoring the limit?**

```python
plugins = client.organization.plugins.list(owner_type="organization", limit=20)

for plugin in plugins:
    print(f"{plugin.id}: {plugin.name}")
```

The limit is being applied, but to each page. Your `for` loop makes the SDK request further pages as needed. Wherever the SDK or the `ant` CLI fetches more pages for you, `limit` controls the page size and places no cap on the total. To handle only 20 plugins, count them and break out of the loop. The option is spelled `Limit` in C# and Go, and `.limit()` in Java and Rust, with the same meaning.